**The Notion `table` and `table_row` blocks**

A `table` block in the Notion API describes the grid, and its children, which are `table_row` blocks, carry the cells:

```
table:      {table_width, has_column_header, has_row_header}
table_row:  {cells: [[rich_text...], ...]}
```

The `cells` value has one inner array per column, and its length must equal `table_width`. Once the table has been created, `table_width` cannot be changed. These constraints are listed in the notion-api skill of Anthropic's claude-tag-plugins repository.